**A regex that is valid elsewhere but has a lookbehind**

A regular expression such as `(?<=ID-)[0-9]+` uses a lookbehind, and one such as `(?=[A-Z])\w+` uses a lookahead. Neither construct is allowed in the `pattern` of a Claude API tool that has `strict: true`. The request fails the same way it would for a plain syntax mistake. Rewrite the expression without the lookahead or lookbehind, and repair any broken syntax. The error to expect in all of these cases is `Invalid regex in pattern field: ...`.